Dina is a freelance mobile developer who has taken over a half-finished app with live video rooms, built in React Native on Zoom's Video SDK. Several things are broken at once, and she wants one checklist to work through.

The Zoom plugin for Claude, in the GitHub repository anthropics/knowledge-work-plugins, has one. Its video-sdk skill includes a React Native troubleshooting guide titled "Common Issues", at `partner-built/zoom-plugin/skills/video-sdk/react-native/troubleshooting/common-issues.md`.

The guide covers seven problems:

1. A session join fails.
2. Event callbacks appear inconsistent.
3. Helper methods return errors unexpectedly.
4. Platform build or runtime issues occur.
5. The Android native build fails on Windows deep paths.
6. Metro cannot resolve `@zoom/react-native-videosdk`.
7. The React Native CLI does not detect the Android SDK or adb.

Dina can match each symptom to its heading and follow the checks or the fix listed there.